**Q: I tried to enable a plugin in Claude Code and got `couldn't turn on <plugin>`. Earlier I also saw `a settings change wasn't saved`. Is the plugin broken?**

Check file permissions first, because both messages have the same fix. Make these two settings files writable:

- `~/.claude/settings.json` in your home directory
- `.claude/settings.local.json` in the project

Then repeat what you were doing, whether that was turning on the plugin or changing the setting.

Two situations need separate handling. If another tool generates the settings file, follow Claude Code's guidance on changes that get lost in new sessions. If one of the files isn't valid, it has to be repaired as a broken settings file.